# Worked example: counting a Claude API request that defines a tool

A developer building a stock lookup assistant sends this body to the beta `POST /v1/messages/count_tokens` endpoint, with `MODEL_ID` replaced by a real model identifier.

```json
{
  "model": "MODEL_ID",
  "system": "You are a stock lookup assistant.",
  "messages": [{"role": "user", "content": "What's the S&P 500 at today?"}],
  "tools": [
    {
      "name": "get_stock_price",
      "description": "Get the current stock price for a given ticker symbol.",
      "input_schema": {
        "type": "object",
        "properties": {"ticker": {"type": "string"}},
        "required": ["ticker"]
      }
    }
  ]
}
```

The role instruction sits in `system`, the top-level parameter for a system prompt, meaning context and instructions for Claude. An array of text blocks would be valid there as well as a string.

The user's `content` is a bare string, which the API reads as an array with a single block of type `"text"`. Writing out an array of typed content blocks is the alternative.

`get_stock_price` is a client tool, one of two tool types. When such a request creates a message, the model may return a `tool_use` content block. The developer then runs the tool with the generated input and can send the outcome back in a `tool_result` block. Server tools, such as the web search tool, are the other type, and each has its own behavior.

Two optional parameters extend the example. `tool_choice` states whether the model uses a specific tool, uses any available tool, decides by itself or uses no tools. `mcp_servers` lists up to 20 MCP (Model Context Protocol) servers for the request.